`web_fetch` in Claude Managed Agents (beta) is the built-in tool that returns web pages to the agent, and it opens a URL only after that URL has appeared in the session through an accepted source. Five sources are accepted: the text of a user message, including end-user text your application relays; the description of a `user.define_outcome` event; the address of a web search result; the text of a page `web_fetch` returned earlier, provided it is not a PDF and shows the full URL; and the text of a custom tool's result when Claude called the tool directly, unless that result is marked `is_error: true`.